Marisol runs a candle shop and has a month of social posts to fill, but she can't tell which scents deserve attention and which are barely moving. The content-strategy skill in Anthropic's Small Business plugin, kept in the GitHub repository anthropics/knowledge-work-plugins, is built for that decision. It has Claude analyze her sales data to find top performers and slow movers, layer in seasonality, and produce a prioritized 30-day content brief. The brief says what to push, what offers to run and what to hold.

Marisol should know where the skill stops. Its output is strategic only. It does no calendar scheduling and makes no creative assets, so she comes away knowing which candles to promote and why, but without dated posts or finished graphics.